**Do old test runs disappear by themselves?**

A hobbyist is building a tabletop-game assistant that writes encounters with Claude. In his old loop the conversation lived in a Python list that vanished when the script exited. He is moving to a hosted agent and wonders whether his dozens of trial conversations will vanish too.

They won't. In Claude Managed Agents (beta), a session is a stateful resource that stores the conversation history server-side, and its transcript persists until you delete it. Ending his script leaves the transcripts in place, so tidying up means deleting them himself.

A related condition concerns Zero Data Retention (ZDR). Claude Managed Agents is not eligible for ZDR, with one exception: self-hosted Managed Agents under Legacy ZDR.